**Do I really have to quit and relaunch Claude Code every time I edit `.mcp.json`?**

No restart is needed on version 2.1.139 or later. That release, dated May 11, 2026, changed the Reconnect action in `/mcp` so that it picked up edits to `.mcp.json` without restarting Claude Code. Save your changes to the file, run `/mcp`, and choose Reconnect. The same release made failures easier to diagnose: when reconnecting to an MCP server failed, Reconnect showed the HTTP status and the URL, so you could see which address was tried and what status came back.